**Acting on an element found earlier**

In the browser toolset of the Claude platform's beta Messages API, `read_page` and `find` results return element references such as "ref_7". A later action can name that element by passing the reference back:

```json
{"type": "ref", "ref": "ref_7"}
```

Two limits apply: the reference belongs to the tab it came from, and navigation or a major re-render makes it stale. The object carrying it is `BetaBrowserRefTarget`.